`test-util` is the feature of the `anthropic` crate that enables the mock in Anthropic's beta Rust SDK for the Claude API. Add it as a dev dependency:

```bash
cargo add --dev anthropic --features test-util
```

A test then creates the mock, queues a reply with `push_message`, and gives the code under test the client that `api.client()` returns:

```rust
let api = anthropic::transport::mock::MockHttpClient::new();
api.push_message(Message::mock("Hi"));
let client = api.client();
```